**Our admins keep a few extra files in `/etc/claude-desktop-ssh` on the box we use for Claude Desktop SSH remote sessions. I'm replacing the folder after a settings file error, so I was going to copy everything over from the old one. Fine?**

Don't copy them from the old folder. The reason for replacing `/etc/claude-desktop-ssh` is that another account may have been able to change what it holds, and that covers those extra files as well. Take them from your administrators' own copies and put them into the replacement folder, `/etc/claude-desktop-ssh.new`. Do that as root, after the new folder is built and before you swap it in for the old one.